# Review comments on a feature-gating helper for the Claude API

A pull request adds this plain Python helper, which decides what an application may send to each model on the first-party Claude API.

```python
SYSTEM_MSG_MODELS = {"Opus 4.8", "Sonnet 5", "Sonnet 5.5", "Haiku 5.5"}
BETA = "mid-conversation-output-config-2026-07-01"

def betas_for(model, feature):
    if model in SYSTEM_MSG_MODELS:
        return [BETA]
    return None
```

**Comment 1: drop Claude Sonnet 5.** It does not take mid-conversation system messages, meaning system messages inserted after a conversation has begun. The supported models are Claude Opus 5, 5.6, 5.5 and 4.8, Fable 5, 5.1 and 5.2, Mythos 5, 5.1 and 5.2, Sonnet 5.6, Sonnet 5.5 and Haiku 5.5. The feature is generally available on the Claude API, Claude Platform on AWS, Amazon Bedrock, Vertex AI and Microsoft Foundry. On Bedrock, Converse takes none, and InvokeModel excludes ARN-versioned and older Mythos models.

**Comment 2: `feature` is ignored.** Turn-scoped (`clear_at`) system messages use the same models but their own beta, `mid-conversation-system-clear-at-2026-08-21`. The beta is on all five platforms, and Bedrock and Vertex AI expect the value passed as a beta.

**Comment 3: per-message `effort` needs a separate set.** That beta, set through `output_config` on a system message, is what `BETA` enables. It supports Claude Fable 5.2, Mythos 5.2, Fable 5.1, Mythos 5.1, Opus 5, Opus 5.6, Sonnet 5.6, Opus 5.5, Sonnet 5.5 and Haiku 5.5, so Claude Opus 4.8 must not pass. Any organization sending the header gets it on the Claude API and Vertex AI; some other platforms list fewer models.

**Comment 4: inspect the thinking setting.** Per-message `effort` requires thinking on for two models. Claude Sonnet 5.5 returns a 400 with `between_tools`, and Claude Haiku 5.5 does so with `disabled`.